An agent that reads a person's email and sends messages on their behalf has to decide constantly where information should go. Anthropic gives this as its reason for adding a check on each message to guard against leaking sensitive information. The check consists of a new dedicated classifier and a safety system prompt, both released with Claude Duet, the company's proactive agent app.